A roadmap carrying more work than its team can handle is something Claude is instructed to point out, and capacity issues are to be raised early. Behind this is a stated preference: a smaller set of commitments delivered reliably beats overcommitting and disappointing people. Both the instruction and the preference are found in roadmap-update, the roadmap skill of Anthropic's product-management plugin.